**Two system prompt additions for Claude Opus 5.6 and what each one costs**

Anthropic offers short passages that correct particular tendencies of Claude Opus 5.6 in applications that call the Claude API. Two of them apply to different kinds of work and move cost in opposite directions.

The first addresses over-reading. On some tasks with search or document tools, Claude Opus 5.6 can read more than Claude Opus 5.5 does, sometimes beyond what the task requires. When that appears in work other than coding, this passage goes at the start of the system prompt:

```text
Keep each tool output small. Use narrow search terms and print only the few lines or the one section you need. Widen only if the first look misses. The reader sees only your final answer, not your research, so anything you found and left out is lost to them.
```

Anthropic's testing found less needless research and costs lower by 10–33 percent on document and research tasks. Scores on web research and workflow evaluations fell slightly, so developers should verify quality on their own tasks. The passage isn't recommended for coding.

The second applies to agentic coding, where Claude Opus 5.6 can begin tool calls before telling the user what it intends:

```text
Before you start, tell the user in a sentence or two what you plan to do. While you work, give the user a short update alongside your next tool call whenever you start a major new part of the work, change your plan, or launch something slow.
```

In Anthropic's testing, adding this to the system prompt led Claude Opus 5.6 to state its plan first reliably, and output tokens rose by about 10 percent.